# How to anticipate Sandbox lifetime and billing in the Modal demo

These steps apply to the Modal self-hosted sandbox demo in Anthropic's claude-quickstarts repository (`managed-agents/self-hosted-sandboxes/modal`), where a webhook app starts one Modal Sandbox per managed-agent session and `sandbox_runner.py` runs the agent's tools inside it.

**1. Work out who can start a Sandbox.** Any person who can create a session in your workspace using the self-hosted environment's `environment_id` gets a Sandbox, and it lands on your Modal bill. The README treats the environment as the unit of trust.

**2. Learn the two limits on a Sandbox's life.** The first is the idle policy, left at the SDK default: once `session.status_idle` arrives with `stop_reason: end_turn`, the runner exits 60s later. Any other event resets the clock. The second is the Sandbox's one-hour hard timeout.

**3. Note the SDK version.** Both of the demo's images pin the Python SDK with this requirement:

```
anthropic>=2.0.0,<3
```

That range admits 2.0.0 and later releases below version 3.

**4. Watch a session start.** After creating a test session, read the webhook logs:

```sh
modal app logs self-hosted-sandboxes
```

The Sandbox's own `[runner]` lines appear in the Modal dashboard under Apps -> self-hosted-sandboxes -> Sandboxes.

**5. Reset while iterating.** Edits to either Python file need a redeploy, while edits to the secret alone do not. For a clean slate, stop the app before redeploying:

```sh
modal app stop self-hosted-sandboxes
```